**Our platform team manages the Claude Enterprise MCP tunnel with Argo CD. What's the sequence for pushing out edited values?**

There are three steps:

1. Edit the values in the Argo CD Application.
2. Start a manual sync.
3. Watch the rollout with these commands:

```bash
kubectl -n mcp-tunnel rollout status deployment/mcp-tunnel
kubectl -n mcp-tunnel get pods -l app.kubernetes.io/component=gateway
```

One condition applies when the change is a new release: set the chart in the Application only after the upgrade's checks pass. Those checks belong to the upgrade procedure, which verifies and prepares the release before you deploy it. The commands assume the name `mcp-tunnel`, so swap in your own install name if it differs.